# Questions and answers: when `/ip-legal:invention-intake` stops, asks or warns

The `invention-intake` skill screens invention disclosures as part of the ip-legal plugin in Anthropic's claude-for-legal GitHub repository. Several conditions interrupt or alter a run.

**Why did it stop before looking at my disclosure?**
Its first action is to read the practice profile, the file at `~/.claude/plugins/config/claude-for-legal/ip-legal/CLAUDE.md`. If `[PLACEHOLDER]` appears in that file, the skill goes no further and points you to `/ip-legal:cold-start-interview`, the interview that writes the profile.

**Why did it say it is the wrong tool?**
That message is prescribed when the profile describes a trademark-only or copyright-only practice with no patent practice. The skill then routes you elsewhere.

**Why am I being asked which matter this is for?**
Matter workspaces are enabled and none is active. Run `/ip-legal:matter-workspace switch <slug>`, or answer `practice-level`. In-house users have workspaces disabled by default, so the skill uses practice-level context for them. With an active matter, it loads `matter.md`, saves under `~/.claude/plugins/config/claude-for-legal/ip-legal/matters/<matter-slug>/`, and leaves other matters' files unread unless `Cross-matter context` is `on`.

**What puts "time-sensitive" at the top of the output?**
Either a US disclosure within the last year does, or any public disclosure where foreign rights are in scope.

**Why does the skill lean toward flagging?**
It regards a missed filing as irreversible, a "one-way door." Its reasons are that the one-year US bar runs, that first public disclosure forfeits foreign rights, and that a competitor can file first. Flagging too much costs only a prior-art search that comes back empty, so Claude is told to stay on the two-way door side.